**Coming from custom tools: what changes with Claude's text editor tool**

Developers who have defined their own tools for the Claude Messages API are used to supplying an input schema, which describes the parameters Claude may send. The text editor tool drops that step. It is schema-less: the schema lives inside Claude's model, the developer provides none, and it can't be modified.

What remains is a short definition with a type and a name. For Claude 4 and later models, the type is `text_editor_20250728`. In the Python SDK:

```python
client = anthropic.Anthropic()

response = client.messages.create(
    model="claude-opus-5-6",
    max_tokens=1024,
    tools=[{"type": "text_editor_20250728", "name": "str_replace_based_edit_tool"}],
    messages=[
        {"role": "user", "content": "Please add a docstring to the top of primes.py."}
    ],
)
```

That `tools` list is not sent only once. In Anthropic's multi-turn example of fixing a syntax error, every later `client.messages.create` call, including those that return tool results, passes the identical definition again.

A built-in schema doesn't mean built-in execution. The tool is client-side and runs in your environment, so the work moves from describing the tool to implementing it, in four steps:

| Step | Work |
|---|---|
| 1 | Initialize the editor implementation |
| 2 | Handle editor tool calls according to their command type |
| 3 | Implement security measures |
| 4 | Process Claude's responses by extracting tool calls and handling them |

A team that wants a new parameter on one of the editor's commands can't add it to this tool, because the schema is fixed. The file-handling code behind the existing commands (`view`, `str_replace`, `create` and `insert`) is the team's to write.